**How a forwarded link can sign a user in as someone else**

Suppose a back end using Sign in with Claude (beta) finds its pending sign-in by searching for whatever value the callback URL supplies. A user who opens a forwarded link can then end up signed in as a different person. The defense is to ask what this particular browser's own session saved when it started the sign-in in Step 1, and to compare that with the URL's value. The parameter in question is `state`, the random value generated anew for every sign-in.